# How to write a readable log from the primary stream

This procedure turns Claude Managed Agents (beta) events from a session's primary stream into log lines. The primary thread is the one for the agent that the session runs.

**Step 1: separate session status from thread status.** Types that start with `session.status_` describe the session, and types that start with `session.thread_status_` describe one thread. The running, idle and rescheduled states exist at both levels. Both idle events include `stop_reason`, and both rescheduled events indicate an automatic retry after a transient error.

**Step 2: expect thread events without multiple agents.** Every session emits `session.thread_status_running` for its primary thread. In a multiagent session, transitions of child threads are cross-posted to the primary stream too, so a status line there may concern a child.

**Step 3: word messages from the carrying thread's viewpoint.** These Python labels are correct for the primary thread:

```python
PRIMARY_LABELS = {
    "session.status_running": "agent is processing",
    "session.status_idle": "task finished, waiting for input",
    "session.status_terminated": "ended by unrecoverable error or archiving",
    "session.thread_status_running": "a thread began executing",
    "session.thread_status_idle": "a thread finished its turn",
    "session.thread_status_rescheduled": "a thread is retrying",
    "agent.thread_message_sent": "task or follow-up sent to another agent",
    "agent.thread_message_received": "report or question from another agent",
}
```

**Step 4: use general wording for other threads.** On a child thread's stream, `agent.thread_message_sent` means that the child sent a message to another thread, and `agent.thread_message_received` means that a message arrived on the child.